In its October 30, 2025 article "Building AI agents for financial services," Anthropic recommends that organizations choose high-impact, low-risk targets for their first AI agents. Suitable processes are those where human oversight already exists or where the consequences of imperfect automation remain minimal. The article names three natural entry points: customer service triage, internal knowledge retrieval and routine data validation. In these areas agents can immediately reduce workloads while humans remain in the verification loop.